Dana, a paralegal, asked Claude in Slack to move a thread to another model. Claude agreed, yet the footer on that very reply still showed the old model's name, and she assumed the request had silently failed.

That footer is expected behavior in Claude Tag. Claude composes the acknowledging reply before the switch is applied, so its footer carries the previous model. The new model's name shows up under the next reply. Dana should send one more message and read that footer. A real failure looks different: when the session can't move to the model she named, Claude states this in the acknowledging reply itself, so she doesn't need to infer anything from the footer.